**Design note: a product that serves Claude to end customers**

*Context.* A team is building a product through which its own customers use Claude. Development happens in Claude Code with the `claude-api` skill, an open-source Agent Skill that equips Claude with current API reference material, SDK documentation and best practices.

*Surface.* The skill supports two options. The Messages API is the primary surface for single requests, streaming chat, tool use, batch processing, prompt caching, structured outputs and custom agent loops. Claude Managed Agents (beta) offers server-managed stateful agents with persistent configs, per-session sandboxes and tools executed on Anthropic's hosting. The team consults the skill on which platforms support Managed Agents, since the fallback on an unsupported platform is the Messages API plus tool use.

*Decision.* The product uses the Messages API, because the team wants to write a custom agent loop. The skill contributes tool use guidance, streaming patterns for the chat UI, and current model IDs, context window sizes and pricing.

*End-customer attribution.* To create user profiles and attribute requests for end customers, a developer runs:

```text
/claude-api user-profiles
```

This subcommand changes the application's code. It is available in the skill bundled with the latest version of Claude Code.

*Related tooling.* A second subcommand, `/claude-api customer-zdr-eligibility`, writes code for checking which end customers are eligible for zero data retention (ZDR). Its requirements are stricter. Before using it, a developer would confirm that:

- Claude Code is on its latest version.
- Claude Code is not running through a cloud platform.
- Claude Code is not running through a Claude apps gateway.
- Telemetry is not turned off.

If any of these fails, the ZDR subcommand is unavailable.